An expired security token and a missing IAM permission look identical to Claude Code when the provider is Amazon Bedrock, since Bedrock returns 403 for each. The permission case can arrive as an `AccessDeniedException`. Signing in again helps only when expiry was the problem and does nothing for a denial. For that reason the error Claude Code shows, `AWS authentication failed`, names a credential refresh and adds `if credentials are current, check AWS permissions and model access`.